The bill for a cached Claude request depends on what content is actually written to the cache, read from it, or left uncached. Newly written content with a 5-minute lifetime costs a quarter more than the base input token price. Content served from the cache is priced below the base rate, with the exact rate varying by model, and everything else is charged as ordinary input. The number of markers in the request is absent from that list, so placing additional `cache_control` breakpoints does not raise the cost.